The stretch goal of the Model Context Protocol (MCP) Governance Working Group is tracked but is not required for the group to count as successful. It calls for the group to receive a Code of Conduct trend report from the formalised Code of Conduct handling body. The report is to be aggregated and anonymised, and it is meant to inform policy revision.